**Sessions for one of our agents can't be created since the move to self-hosted Claude Managed Agents 0.20.0. It has several subagents, each with its own skills. What might be clashing?**

Compare the `name` of every skill across the agent and its subagents. Release 0.20.0 began requiring skill names to be unique there: if two different skills share a `name`, you can't create the session. A setup like that could work in 0.18.0.

For example, the agent might have a skill named `summarize` while a subagent has a different skill also named `summarize`. Rename one of the two, or remove one, and try creating the session again.